A developer at an architecture firm maintains a tool that lists the firm's Claude projects and shows the sessions behind each one. Unfamiliar IDs have begun to show up, and she wants to recognize those projects and fetch only their sessions.

They belong to the new projects experience, in beta for Claude Enterprise organizations, which the Compliance API has covered since November 30, 2026. The project endpoints mark such projects in two ways: `is_coordinated` is `true`, and the ID begins with `chan_`. Their sessions come back from the remote session endpoints.

To narrow the remote session list, she passes the projects that she cares about in the `project_ids[]` filter. That filter accepts IDs of new-experience projects only, so her tool should check for the `chan_` prefix or the `is_coordinated` value before it adds an ID.